Missing from Microsoft Foundry (hosted on Azure) and from the three-model Amazon Bedrock list, yet supported on every other listed platform, is a coverage pattern shared by two models for mid-conversation effort changes. They work with this beta on Claude Platform on AWS, on Amazon Bedrock (`bedrock-runtime`), on Anthropic-hosted Microsoft Foundry, on both forms of Claude Models on Google Cloud and on the Claude API. Those two are Claude Opus 5.6 and Claude Fable 5.2, and the Messages API feature is called per-message effort.